**Search numbers choose, fresh numbers get reported**

Measurements taken while a latency search explores Claude API configurations on an eval are used to pick its two results, and the report takes its numbers from a later step. After the choice, the results are run again in a new full pass, alongside the baseline (the setup in use today) and up to two ties per result. Where tasks were set aside, that pass runs on them. This step, whose figures fill the report, is the final re-run.